Wherever a marketplace file sits inside an `acme-corp` repository, the owner wildcard `{ "source": "github", "repo": "acme-corp/*" }` covers it in Claude Code v2.1.223 or later. In `strictKnownMarketplaces` the entry matches every such location, which is looser than exact entries, where the location must be identical or undefined on both sides. In `blockedMarketplaces` the entry blocks every location in the matched repositories. To restrict the allowlist wildcard to one location, add the `path` field, and Claude Code then requires that exact value.